Existing cross-organization keys, those from claude.ai or the Claude Console that already work across all organizations under a parent organization, retain that access. The rule for new keys is different: creating a key with such reach requires a parent organization that is enrolled in Centralized Management and includes a Claude Enterprise organization, and a key newly created in claude.ai covers its own organization only.